**Q: Our team reaches Claude through an LLM proxy, and some of us use Bedrock. Does Claude Code's auto mode ask the server to review actions in those setups, or do we need a particular plan?**

No particular plan is needed. Claude Code v2.1.278 or later asks for server-side classifier review by default on Claude Platform on AWS, Amazon Bedrock, Google Cloud's Agent Platform, and Microsoft Foundry. It also does so whenever `ANTHROPIC_BASE_URL` points at an LLM gateway or proxy. Server-side review means the server checks auto mode's actions within the session's model requests, replacing Claude Code's own classifier requests.

A signed-in Claude apps gateway session has a higher minimum of v2.1.280. A gateway or proxy that drops the review request or its results can keep the server from reviewing the session.